**`AWS_BEARER_TOKEN_BEDROCK` in Claude Code sessions started from the app**

`AWS_BEARER_TOKEN_BEDROCK` carries the user's identity-provider token for Claude Code sessions started from Claude Desktop on 3P when the app uses identity provider sign-in for Amazon Bedrock (Claude Desktop 2.7032.0 or later). It is the same token that the app sends to the organization's authenticating proxy. These sessions also use the same proxy URL as the app, the one set in `inferenceBedrockBaseUrl`.